**PHP, Managed Agents with async tools. Which field and which events show that the server closed an MCP call versus a `bash` call?**

Check `isError`. When the server closes a call in a Claude Managed Agents session with async tools (beta), it writes a result with that flag set to `true`. PHP and Java name the field `isError`, C# and Go name it `IsError`, and elsewhere it is `is_error`. The event type follows the kind of tool. An MCP tool call gets an `agent.mcp_tool_result` event, while a built-in tool call, such as one to `bash`, gets `agent.tool_result`. If the agent also has custom tools, watch a third type, since a closed call to one of those is recorded as `user.custom_tool_result`.